**I spend most of my day in Claude Code. My understanding is that the Windsor.ai plugin lets me pull CRM and finance data without leaving the terminal, not only ad data. Correct?**

Correct, according to the plugin's listing in the Claude marketplace. One description there says that Windsor.ai Ads and Marketing Data connects Claude Code to 325+ business data sources via Windsor.ai. It lists six kinds of data you can query: marketing, sales, CRM (customer relationship management), ecommerce, finance and analytics. The named examples are Google Ads, Meta, HubSpot, Salesforce, Shopify and Stripe, followed by "hundreds more", and the queries run "directly from your terminal". The same listing elsewhere refers to Windsor.ai's 350+ sources, while 325+ is the figure in the Claude Code description.